`/math-proof:siege`, the multi-agent skill of the math-proof plugin for Claude Code, tells Claude to stop before round 1 if any of its three sub-agents is listed under neither its bare name (such as `math-proof-judge`) nor its scoped name (such as `math-proof:math-proof-judge`). Claude is to report that the plugin's sub-agents are not in the session's agent list. It then tells the user to open `/plugin` to check that math-proof is installed and enabled, restart Claude Code, and give the same `/math-proof:siege` line again.